BoldTrail BackOffice is a plugin listed in the Claude marketplace on claude.com. Its listing presents it as a way to simplify real estate transactions and automate back-office tasks, and describes it as "built for faster, smarter workflow." That phrase is the listing's own wording. The page carries an "Add to Claude" link along with a list of the plugin's tools.